**The two credential categories in a vault**

A vault in Claude Managed Agents stores credentials that Anthropic manages on your behalf. Its contents fall into two categories. MCP credentials, of type `mcp_oauth` or `static_bearer`, authenticate connections to MCP (Model Context Protocol) servers. Environment variables, of type `environment_variable`, serve services that authenticate through an environment variable; this type is not yet supported on self-hosted sandboxes. A session gains access to a vault when its ID is listed in `vault_ids` at session creation.